**Linked billing keeps requests inside your organization's limits**

Linked billing changes who pays for a Claude API request, and it leaves the place where the request runs unchanged. The feature, in beta as part of Claude Platform OAuth, bills a linked customer's Claude organization while the request is processed in yours. Four of your settings apply as a result: your rate limits, your usage tier, your model access, and your service tier. A request billed to a customer is subject to them just as a request that you pay for is.